**A feature stopped working under a customer-managed key**

When a feature quits working in Claude Platform or Claude Enterprise, one possible explanation is that it was switched off by customer-managed encryption keys, known as CMEK. Each product has its own list of features that CMEK turns off, so a Claude Platform user reads the Claude Platform list and a Claude Enterprise user reads the Claude Enterprise one. If no troubleshooting case matches the problem, your Anthropic account team is the contact.